`medium` is the default effort of Claude Opus 5.6 on the Claude API, so it applies whenever a request leaves effort unset. Effort is the parameter that steers adaptive thinking, the mode in which the model itself decides how much to think. Because adaptive thinking is always on for Claude Opus 5.6, effort is the developer's control over thinking depth.